**Will a trainee see more than before?**

An operations lead is deciding whether new technicians may use Claude with the company's service records. Trainees have a narrower role than senior staff, and she wants to know whether going through Claude would widen what they can reach.

With the Motherboard connector for Claude, it would not. Motherboard is the company's service knowledge platform for field service work, and the connector uses each person's existing Motherboard permissions. Claude sees only what the user is allowed to see in Motherboard, because every request runs under that user's own account and role. A trainee who signs in gets answers drawn from the records a trainee's role permits, and a senior technician gets answers drawn from the records that role permits. The limits are the same ones Motherboard already applies to each account.